**We've picked the lowest piece price before and then got hit with a tooling charge. Does the Claude for Manufacturing comparison catch that kind of thing?**

The `supplier-quote-request` skill adds a column for it. Wherever any bid carries tooling, the comparison table gets a First-order total, which is the extended price (unit price × break quantity) plus one-time tooling, labelled "includes one-time tooling". The skill says a bid that is cheaper per piece and dearer once tooling is counted is the finding the separate tooling line exists to show. A related trap is also covered: when a supplier's MOQ (minimum order quantity) is above the break quantity, that row is flagged, because the price does not buy that quantity.